Before leaving for a conference, the owner of an invoice data extractor asked a colleague to find a faster Claude API setup. The colleague's first instinct is to edit the production settings for each experiment and commit the winner.

A measured latency search, which tests many changes on an eval, keeps experiments away from live code. While it runs, the settings under test stay in the test runner or behind a flag. Once a result is chosen, its changes are applied as uncommitted edits, one change at a time. With the owner away, each change becomes its own patch file instead. In both cases a commit happens only on the owner's word. The colleague can also offer to commit the report and the timing code, with "don't commit" among the options the owner may pick.